**`claude-code-tools/index.d.ts` and `claude-code-mcp/index.d.ts`**

These two declaration files are generated by Claude Code in the `.claude-plugin/types/` directory of a mod, a plugin whose hooks handle events (v2.1.287 or later). `claude-code-tools/index.d.ts` declares the inputs and results of the built-in tools, so a check on the event argument `e` narrows its type:

```javascript
e.tool === 'Bash'
```

`claude-code-mcp/index.d.ts` covers the inputs of the session's MCP tools. Claude Code updates it when the mod hot-reloads while a server is connected.